A team building a contract-drafting assistant with Claude already manages encryption keys for its databases in its own cloud account. The lead developer wants stored Claude data encrypted with a key from that same place, so the team holds the key itself.

Customer-managed encryption keys (CMEK) fit this goal. The organization creates a key in one of three services it runs in its own cloud: AWS KMS, Google Cloud KMS, or Azure Key Vault. Anthropic then uses that key to encrypt certain data that Claude stores at rest. The word "certain" matters: CMEK does not cover everything, and the product in use, such as Claude Platform or Claude Enterprise, decides which data the key encrypts. To begin, the team picks the service that will hold the key and follows the setup for that service.